Marta is sketching the design of an internal assistant on a whiteboard. Her one application server talks to Claude, but it must reach two different outside services, and she is unsure which box plays which role or whether she needs a separate application for each service.

The basic architecture of Model Context Protocol (MCP) answers both questions. Her own server is the MCP Client. It connects to MCP Servers, and each MCP Server contains tools, prompts and resources and calls an outside service. One MCP Client can connect to more than one MCP Server, so a single application is enough. Marta draws her server once, labels it the MCP Client, and draws a line from it to each of two MCP Servers. From each MCP Server she draws one more line to the outside service that it fronts.